**Claude passed a ref for an element that's gone. Will the API catch it?**

No, the Claude API can't detect a stale or unknown reference. With the browser use tool (`browser_toolset_20260801`), the mapping from references like `ref_3` to page nodes lives in your executor, so your code has to notice and report the problem. Answer the call with an error result along these lines:

```json
{
  "type": "tool_result",
  "tool_use_id": "toolu_01D7FLrfh4GYq7yT1ULFeyMV",
  "toolset_name": "browser",
  "is_error": true,
  "content": "Error: ref_3 is stale or not found on the current page. Re-read the page to get fresh references."
}
```

Claude then reads the page again to obtain current references. If more calls follow in the same turn, don't run them; answer each with `is_error: true` and `Not executed: an earlier action in this turn failed.`